A custom tool's answer can arrive too late in a Claude Managed Agents session (beta): if the server has already archived the thread that made the call, it can reject the `user.custom_tool_result` with a 400. A client following dynamic workflow runs logs the refusal and keeps reading events. Python catches `anthropic.BadRequestError`. TypeScript tests for `Anthropic.BadRequestError` and lets everything else propagate:

```typescript
try {
  await client.beta.sessions.events.send(session.id, {
    events: [{
      type: "user.custom_tool_result",
      custom_tool_use_id: event.id,
      content: [{ type: "text", text: result }],
    }],
  });
} catch (error) {
  if (!(error instanceof Anthropic.BadRequestError)) throw error;
  console.log(`Answer to ${event.name} refused: ${error.message}`);
}
```